With Get project details, a Claude Enterprise organization checks a Compliance API project delete whose last call did not return 200 (a 200 already means a project in the new projects experience is gone). The key needs the read scope, `read:compliance_user_data`, and must cover the project's organization.

| Result | Meaning |
| --- | --- |
| The project | Not deleted yet |
| 404, where a read such as List projects returned the project just before the delete | Usually gone |
| 403 or any other 404 | Does not show whether it is gone |